A 32,000-token context and 1024-dimension vectors by default: those figures hold across four of Voyage AI's latest-generation text embedding models. Shorter vectors of 256 or 512 dimensions are available too, as are longer ones of 2048. The models with this common specification are the general-purpose `voyage-4-large`, `voyage-4`, and `voyage-4-lite`, plus the code retrieval model `voyage-code-4`.